# Design note: keeping Claude Desktop SSH sessions on our launcher

**Context.** We run Claude Desktop on Amazon Bedrock with a named AWS profile. From version 7.37095.0, the Claude Code engine on a Linux or macOS SSH host can sign in with the host's profile of that name. We want our launcher, the program that starts Claude Code for us, to start every new session.

**Fallback to avoid.** A launcher that the host names is used only while `claudeCodeProcessWrapperEnabled` is on. If the key is off or unset, or Claude Desktop finds no launcher on the host, the new session signs in with the host's profile.

**Decisions.**

1. Every host that `sshHostAllowlist` allows names the launcher.
2. `claudeCodeProcessWrapperEnabled` is turned on in the device's managed profile, so users can't turn it off.
3. `inferenceBedrockAwsDir` points to a folder outside the user's home directory, and the device's AWS files move there. SSH sessions are then refused across the deployment unless a launcher on the host starts Claude Code.

All three keys are delivered where users can't change them.

**Constraint.** Decision 3 doesn't suit a single sign-on profile, because that profile must stay in `~/.aws`.

**Remaining risks.**

* Claude Desktop gets its information about the launcher from the host, as the account that signed in. It can't make sure that a host reporting no launcher has none, or that a launcher is ours. We need our own controls on the host to keep Claude Code from running without the launcher.
* These keys can't be relied on to end an engine that is already running. Ending one means stopping its processes on the host and revoking its credentials in AWS.